Tomás is writing a helper function for his research lab's tooling. It should look up one item attached to an agent run, and he first drafts it with a single argument, the item's ID. Then he wonders whether that is enough.

It is not. The Claude API's Get Session Resource endpoint, part of the Managed Agents beta, takes two path parameters, and both are strings. `session_id` names the session, and `resource_id` names the resource, such as a repository, file or memory store belonging to that session. Both values appear in the URL:

```
GET /v1/sessions/{session_id}/resources/{resource_id}
```

Tomás changes the function to accept two strings. A resource ID looks like `sesrsc_011CZkZCKr6eXym1gWMPdQiu` in the example response, and it goes in the last segment of the path, after the session ID.